**Q: I assigned the role in Azure a minute ago, and my Key Vault key still fails verification for Claude. Did I set something up wrong?**

Possibly nothing is wrong: a new role assignment can take a few minutes to take effect, so wait and try again. If verification of your customer-managed encryption key (CMEK) on Azure Key Vault keeps failing, look at the other causes. The key's current version needs the correct organization tag. An unsupported key type fails, as does an AES key shorter than 256 bits, and in either case you create a key of a supported type and add that one instead. Finally, the vault's network rules may be blocking Anthropic, so compare them with the vault settings that Anthropic needs.